A sports app generates a recap after every amateur football match. Each Claude API request includes the whole season's history, and each reply runs to several paragraphs that fans rarely finish. Recaps appear later than the developer wants.

Both ends of the request add time. Minimizing the number of tokens, the units a language model counts in place of words, in the input prompt and in the expected output reduces latency. The fewer tokens Claude has to process and generate, the faster the response.

The developer can send only the match details the recap needs and ask for a single paragraph. The aim is fewer tokens while still maintaining high performance, so he should check that the shorter recaps remain good. Finding the right balance among prompt clarity, output quality, and token count might require some experimentation.